**I'm a designer with no writer on my team, and my error messages and button labels always sound clunky. Does Claude Cowork have something for that kind of text?**

It does. The Design plugin for Claude Cowork includes a command named `/ux-copy`, which writes or reviews UX copy, the text that appears inside a product's interface. It handles microcopy, error messages, empty states and CTAs (calls to action). Because the command both writes and reviews, you can use it to draft an empty-state message that doesn't exist yet or to get feedback on an error message you already wrote. Add the Design plugin to get `/ux-copy`. Where an admin manages plugins, it may not be available yet.